**How to run a first session with the Adspirer Search Ads commands**

Adspirer Search Ads is Adspirer's Claude plugin for running Google Ads and Microsoft Advertising search campaigns. It includes four slash commands, and one sensible order for a new user follows.

1. **Connect the accounts.** Run `/setup`. This command connects Google Ads and Microsoft Advertising to Adspirer, lets you choose which accounts to work on, and gives a first look at what is running.

2. **Confirm the connection.** Run `/status`. It shows which Google Ads and Microsoft Advertising accounts are connected and active on Adspirer Search Ads, and how much of your plan's usage is left.

3. **Get a scorecard.** Run `/performance-review`. The result covers your Google Ads and Microsoft Advertising campaigns compared with the previous period, and it lists the top problems and next actions. The scorecard is read-only.

4. **Look for spend that does not convert.** Run `/wasted-spend`. It examines both platforms for non-converting spend, such as search terms, keywords and campaigns, and proposes fixes. Each proposed fix is applied only after you approve.

The sequence in short form:

```
/setup
/status
/performance-review
/wasted-spend
```

Beyond the two ad platforms, the plugin can also read Google Analytics 4, Search Console and Tag Manager. That access depends on you connecting those tools.